# Worked example: from setup to the first Linear ticket in Claude Tag

Priya is an admin whose team discusses bugs in channel threads and tracks them in Linear. She wants Claude Tag to file tickets and post status updates from those threads, which the Linear connector allows in any channel where it is on.

She already has a Linear API key for Claude. Before touching the form she considers reach, because this will be the first Linear credential added from the **Claude's connectors** tab. Such a credential is on in every workspace and channel as soon as it is saved. Priya is content with that. Had she wanted fewer channels, she would have needed to address it before saving.

She opens **Organization settings > Claude Tag > Claude's connectors**, clicks **Add**, selects **Linear**, fills in the connect form, and clicks **Connect**.

To confirm the result, she starts a new thread in a channel where the connector is on and writes:

```text
@Claude what can you access from this channel?
```

Linear is in the list, which tells her the connector is live.

Her colleague Tom has a bug discussion that began the day before. A new thread would pick up the connector automatically, but his is an existing thread, so he names the service in his request:

```text
@Claude file this as a ticket in Linear
```